Existing workspaces carry your real traffic during the cutover to Enterprise Frontier Safeguards (EFS), a beta feature, on Claude Models on Google Cloud (Anthropic managed). The newly enabled workspace handles only test requests in the meantime. If a second workspace is already sending data to the chosen bucket, bucket activity can't time the cutover, and your Anthropic account team is the place to ask. Otherwise, note when the first new object lands under `safeguards-data/slab/` in your organization's folder. If it appears at 14:05, the earliest time for real traffic is 14:15, because the required wait is 10 minutes.